Amara builds a recipe planner in Rust on top of an MCP server. She sends the list of available lookups only with the first request and omits it from follow-ups, assuming once is enough. A plan that needs a pantry check and then a price check needs that list again.

In the Rust client of the Model Context Protocol "Build an MCP client" tutorial (docs version 2026-07-28), one helper makes every call to Claude: `request_model(&self, messages: &[Message]) -> Result<Vec<Value>>`. It includes the tools on every request, so Claude can keep calling them across turns:

```rust
let request = MessagesRequest {
    model: MODEL_ANTHROPIC,
    max_tokens: MAX_TOKENS,
    messages,
    tools: &self.tools,
};
```

`messages` is the current history. The helper returns the reply's content blocks untouched, which leaves `process_query` to sort them into text and tool requests.